The SDK client for Claude Models on Google Cloud (Anthropic managed), in its latest version, is one of two routes for creating user profiles on that platform. The other is the organization-level base URL. Either way, you authenticate with Google Cloud credentials and not with an API key. To attribute a later request to an end customer, pass the ID in the SDK's user profile argument, which sets the `anthropic-user-profile-id` header.